Under the preserved-thinking check, which some Claude models run, the thing compared is the conversation as sent. Location therefore decides whether trimming history is an edit. Context editing (clearing old tool uses or thinking) and compaction (summarize and continue) happen on the server, and neither counts as one. The very same trim performed by the client does count. Anthropic's Preserved thinking page says which models run the check.